**Will Claude's reasoning and the pictures people upload show up when I pull a cloud session's transcript with the Compliance API?**

No on both counts. The Compliance API's remote session messages endpoint, `GET /v1/compliance/apps/sessions/remote/{session_id}/messages`, excludes thinking blocks and images. What it returns is the conversation itself: user prompts, assistant responses, and the tool calls and tool results.

Two more gaps affect how you read it. A transcript doesn't hold every message that Claude received, and a message with the `user` role did not necessarily come from a person. Remote sessions include those that run in the cloud in Anthropic-managed environments. The endpoint is read-only and limited to Claude Enterprise organizations, and coverage of some products is in beta.